A paralegal once told Claude in Word that her firm prefers a certain heading format, and Claude saved a note about it. The format has since changed. She deleted all her saved chats, yet the note remains, and she can't find a screen that lists what Claude remembers.

Claude for M365 keeps such memory notes in a local store called `claude-memory`. A note lasts until it is deleted or the browser profile is wiped. Deleting saved conversations leaves notes untouched, and no setting exists for viewing or deleting them. Claude itself can delete a note, so her route is to ask Claude to forget the old format. For future notes, she can watch the chat: whenever Claude saves one, a notice appears with an Undo button, which removes the note or restores its earlier text.